When a Zoom Video SDK iOS app reconnects or a device changes, the event deserves handling as a first-class state transition. The app should also reconcile its subscribe/unsubscribe transitions across video, audio and share streams, and use user/session IDs as the keys for participant state. All three recommendations belong to the event and state handling check of the Video SDK iOS 5-Minute Preflight Runbook, which the partner-built Zoom plugin includes in Anthropic's knowledge-work-plugins GitHub repository.